**The `aws-external-anthropic.$AWS_REGION.api.aws` host for telemetry updates**

`aws-external-anthropic.$AWS_REGION.api.aws` is the hostname that Claude Platform on AWS uses for the Update a Telemetry Destination endpoint. The AWS region is part of the hostname itself, and the regular Claude API path follows it. To change a destination, an OTLP/HTTP endpoint that receives exported spans, send the POST request to this URL:

```
https://aws-external-anthropic.$AWS_REGION.api.aws/v1/organizations/telemetry_destinations/$DESTINATION_ID
```

`$DESTINATION_ID` stands for the destination's ID, which has the form `tdst_...`.